An interior design studio has a chat panel in which clients send notes, room photos and floor plan documents to an agent. The developer also wants a way to set a goal for the job and a stop button.

Claude Managed Agents (beta) has a user event for each need:

- `user.message` is a user message with text, image or document content, which covers the notes, photos and plans.
- `user.define_outcome` defines an outcome, meaning a result for the agent to work toward.
- `user.interrupt` stops the agent while it runs.

The stop button needs careful labeling if the session's agent has dynamic workflows turned on. A `user.interrupt` event does not end any workflow run, so the interface should not tell the client that every run is over just because the interrupt was sent.